**Q: My Claude skill says to validate things properly before creating a project. Surely that's clear enough?**

Anthropic's "The Complete Guide to Building Skills for Claude" treats that wording as ambiguous language, one of its common causes of Claude not following a skill's instructions. It sets the vague version against an explicit checklist:

```
# Bad
Make sure to validate things properly

# Good
CRITICAL: Before calling create_project, verify:
- Project name is non-empty
- At least one team member assigned
- Start date is not in the past
```

The good version says when the checks happen, which is before `create_project` is called. It also spells out concrete conditions: the project name is non-empty, at least one team member is assigned, and the start date is not in the past.